The `claude_code.llm_request` OpenTelemetry trace span in Claude Code received an `effort` attribute in version 2.1.274 (September 17, 2026), matching the `api_request` event. That version also improved the output of `OTEL_LOG_RAW_API_BODIES=file:<dir>`. It added a new `index.jsonl` file and the event attributes `request_body_id` and `message.id`, which link each response to its request file and to its transcript message.